**Subagent model and effort in a latency search**

Subagent model and effort count as their own axis when a Claude API task runs subagents. A measured latency search, which compares many speed changes on an eval, does not tie them to the main model's settings. It searches them the same way it searches the main model and its effort. The cost limit per task is applied to the whole configuration, so the main model and the subagents are judged against it together.